**Refused, or not there at all?**

Two teams at a university lab file the same ticket with Owen, their platform administrator: "the agent can't get our repo." Both use Claude Managed Agents, in beta on the Claude API, and Owen has been answering such tickets by guesswork.

The session's error events separate the cases. He requests them for each session:

```
GET /v1/sessions/{session_id}/events?types[]=session.error
```

For the first team, the `session.error` event's `error.type` is `repository_forbidden_error`, meaning the repository host refused access to the repository. For the second, it is `repository_not_found_error`, meaning the host reported the repository as not found.

Owen tells the first team to look at access on the host and asks the second to confirm the repository they specified. Both error types also include a `message` and a `repository_url`, which may be null, for his replies.